**I'm building a spreadsheet of our sandbox's Claude calls. Which columns predict failure?**

*Managed Agents, cloud sandboxes, `limited` networking.*

Two columns do it. The first is the action that the call performs, such as reading a session or deleting a memory store. The second is the owner of the API key: either the session's organization, meaning the organization that runs the session with all of its workspaces, or another Claude organization. Some actions fail with a key from any organization, and deleting a memory store is one. Others fail when another organization owns the key: reading a session is not affected with the session organization's key but fails with an outside one. These rules belong to Claude Managed Agents, which is in beta.